The Microsoft Graph consent URL for Claude for Outlook is opened and accepted by a Global Admin. It uses the endpoint `https://login.microsoftonline.com/organizations/v2.0/adminconsent`, with `client_id=c2995f31-11e7-4882-b7a7-ef9def0a0266` and `redirect_uri=https://pivot.claude.ai/auth/callback`. Its `scope` parameter requests Mail.ReadWrite, Calendars.Read, People.Read and User.Read, each prefixed with `https://graph.microsoft.com/`, plus offline_access. The claude-for-msft-365-install plugin gives it in full:

```
https://login.microsoftonline.com/organizations/v2.0/adminconsent?client_id=c2995f31-11e7-4882-b7a7-ef9def0a0266&scope=https://graph.microsoft.com/Mail.ReadWrite%20https://graph.microsoft.com/Calendars.Read%20https://graph.microsoft.com/People.Read%20https://graph.microsoft.com/User.Read%20offline_access&redirect_uri=https://pivot.claude.ai/auth/callback
```